**Shortest way to cache a Claude request in Rust without tagging blocks one by one?**

Call `cache_control` on the request params. In the Claude API Rust SDK (the beta `anthropic` crate), `MessageCreateParams` has that setter, and using it there caches up to the last cacheable block of the request.

```rust
use anthropic::types::messages::CacheControl;

let params = params.cache_control(CacheControl::ephemeral());
let message = client.messages().create(params).await?;
```

The same method name exists on individual blocks, as in `TextBlockParam::new(long_system_prompt).cache_control(CacheControl::ephemeral())`, which places an explicit breakpoint on the block you chose. The params-level call spares you that choice. To see how many tokens a request read from the prompt cache, check `message.usage.cache_read_input_tokens`.